**Q: My leads went up when I spent more on ads. That means it's working and I should keep raising the budget, doesn't it?**

Not if each result is getting more expensive. The ad-manager skill in Anthropic's Small Business plugin says that rising spend combined with rising cost per result means the channel is saturating: the audience is running out. It calls "It's working, spend more" the most expensive wrong call in paid ads. In the skill's sample case, leads rose from 21 to 34 and a bad recommendation was to double the budget. Spend had gone from USD 900 to USD 1,840, though, and cost per lead had climbed from USD 43 to USD 54.